Overnight, a data engineer's report script stopped finding the fields it expected. The script ran Claude Code non-interactively, read the JSON that came back, and had worked unchanged until she upgraded in mid-May 2025.

The cause was a breaking change in Claude Code 0.2.117, released on May 17, 2025. From that version, the JSON output of `--print` returned nested message objects. The change was made for forwards-compatibility as new metadata fields were introduced, so her parser had to be updated to read the nested structure.

Version 0.2.117 also introduced three additions: the `settings.cleanupPeriodDays` setting, the `CLAUDE_CODE_API_KEY_HELPER_TTL_MS` environment variable, and `--debug` mode, which is turned on with a flag:

```bash
claude --debug
```